**The pre-release checklist for a Claude Code plugin**

The pre-release checklist for a Claude Code plugin has six steps to complete before the first release, so that the plugin works for its users:

1. Choose a permanent name.
2. Decide how to version the plugin.
3. Validate it.
4. Install it from a local marketplace, a JSON catalog that lists the plugin.
5. Fill in the metadata that users see.
6. Run the eval suite, if the plugin has one.

Later releases need a shorter pass: check the version, validate the plugin, and confirm that the new version loads.